One workspace or the entire organization may end up with Access Transparency turned on after a particular step in securing stored Claude data. That step is attaching a key that the customer created in its own AWS KMS, Google Cloud KMS, or Azure Key Vault. The possible change is among the things an organization commits to when it adopts customer-managed encryption keys (CMEK).